**`migrate`, `preserved-thinking-migration` and `cost-optimize`**

The Claude API skill's `migrate` subcommand explains the preserved-thinking check, which matches replayed `thinking` blocks to their conversation on models such as Claude Fable 5.1 and Opus 5.5, and lists the append-only form of each edit. `preserved-thinking-migration` is its executable form for an existing harness: scan, measure, fix, re-measure. `cost-optimize` is a sibling and is not a prerequisite. A prefix edit found there while auditing for mid-task cache-breakers is the same finding as a preserved-thinking break.